**Filters and daily buckets**

A project or project tag filter restricts a Usage and Cost Analytics API report to the rows for one claude.ai project or one code. Setting `time_bucket_width` to `1d` changes the report another way, giving each day separate rows. Either version can span up to 31 days, and separate limits apply to shorter time buckets and other dimensions. Reports by project and project tag are in beta for Claude Enterprise organizations with access to project tags.